**Argo CD automated sync during a tunnel route change**

Automated sync in Argo CD should be turned off while you add a route to a Claude Enterprise MCP tunnel. The steps it stays off for are checking the proxy's server certificate, mapping the route name to the server, checking the proxy settings, and applying the change to the running tunnel stack. The sequence is not a one-time edit for the whole tunnel: it is carried out on each cluster or host where the tunnel stack runs.